A researcher at a university lab runs a script that summarizes interview transcripts. The model it relied on, Claude Sonnet 4.5, has been retired on the Claude API, and he needs to know what to use instead and how much of the script to edit.

Anthropic's recommendation, given in its changelog entry of Nov 30, 2026, is Claude Sonnet 5.5. The first step is to change the model in each request. Where the script has `claude-sonnet-4-5` or `claude-sonnet-4-5-20250929`, both of which now return an error, the value becomes:

```
claude-sonnet-5-5
```

Swapping the ID is only part of the move. Anthropic also directs developers to follow the migration guide for the other changes to make, so the researcher works through that guide as well as editing the model string.